# The return value of Send Events on Amazon Bedrock

When a client posts events to a Claude Managed Agents session on Amazon Bedrock (the beta endpoint POST `/anthropic/v1/sessions/{session_id}/events`), the reply describes the client's own input: the events that were successfully sent. The response object is named `BetaManagedAgentsSendBedrockSessionEvents`, and it keeps those events in `data`, an array of `BetaManagedAgentsBedrockInputEvent`.

An element of `data` is one of six types.

`BetaManagedAgentsBedrockUserMessageEvent` is a user message in the session conversation.

`BetaManagedAgentsBedrockUserInterruptEvent` is an interrupt. It pauses the agent's execution and hands control back to the user.

Two types concern tools, and they are easy to confuse. `BetaManagedAgentsBedrockUserToolConfirmationEvent` is a decision about a tool execution that is still pending: it approves the execution or denies it. `BetaManagedAgentsBedrockUserCustomToolResultEvent` is an outcome: the client sends it to supply the result of executing a custom tool.

`BetaManagedAgentsBedrockSystemMessageEvent` is a system message sent mid-conversation. Its system-role content is appended to the session as a `role: "system"` turn. Such messages work only on models that accept mid-conversation system messages.

`BetaManagedAgentsBedrockUserMCPElicitationResponseEvent` is the sixth type, an answer to an `agent.mcp_elicitation` event in the form the service returns it. The response includes one for every answer sent, whether or not the service applied it.

Code that parses the response should therefore treat `data` as a list of mixed types and check what kind of event each element is before reading it.